To try out different scenarios in a spreadsheet model, a user of Claude Sheets can move sliders. To find out where a figure comes from, the same user can trace that number, or any other, back to the formula behind it. Anthropic's Claude changelog groups scenario sliders and formula tracing under one name, dynamic sheets, in its announcement that Claude Sheets was generally available.